An install of an MCP tunnel in Claude Enterprise is running with "your own CA", and the team now wants to issue the proxy's server certificate itself. That means switching to "your own server certificate", under which the certificate authority (CA) key is in the team's own certificate system. The way to get there, as with any change of certificate option on a running install, is a second install that takes the place of the original.